Zoom's `/oauth/devicecode` endpoint, used at the start of the Device Authorization Flow, answers with five fields: `device_code`, `user_code`, `verification_uri`, `expires_in` and `interval`. The sample response in the partner-built Zoom plugin (anthropics/knowledge-work-plugins) gives `https://zoom.us/activate` as the verification address, 900 seconds (15 minutes) as the lifetime and 5 seconds as the polling interval:

```javascript
{
  device_code: "GmRhmhcxhwAzkoEqiMEg_DnyEysNmsh6JCl-fNkAghaUg",
  user_code: "ABC-DEF",
  verification_uri: "https://zoom.us/activate",
  expires_in: 900, // 15 minutes
  interval: 5 // Poll every 5 seconds
}
```